**Which flags does `ant` take for a basic Messages API call? I keep guessing `--prompt`.**

In a basic call the user's text goes in `--message`. The subcommand in the `ant` CLI that calls the Claude Messages API is `ant messages create`, and a first request uses three flags: `--model`, `--max-tokens` and `--message`. The CLI has to be installed and authenticated first, for example with `ant auth login`.

```bash
ant messages create \
  --model claude-opus-5-6 \
  --max-tokens 1024 \
  --message '{role: user, content: "Hello, Claude"}'
```

Here the model is `claude-opus-5-6`, `--max-tokens` is 1024, and the single-quoted `--message` value carries a `role` and a `content`. The command responds with the full API object.